**Glossary: four terms for writing IAM policies on Claude Platform on AWS**

All action names below belong to the `aws-external-anthropic` namespace.

**Account-scoped action.** An action that is not limited by a workspace ARN and is written with `Resource: "*"`. `ListAccountUsage` and `ListAccountCost` are examples. They authorize the Usage and Cost Analytics API routes `GET /v1/organizations/analytics/usage` and `GET /v1/organizations/analytics/cost`, in that order, and naming a workspace ARN on either one has no effect.

**Action without a public route.** Most actions correspond to API routes, but some do not. `ListAccountRateLimitIncreaseRequests` and `CreateAccountRateLimitIncreaseRequest` govern the **Request higher limits** button in the Claude Console and have no public API route. They are also account-scoped: a statement with a workspace ARN as its `Resource` does not grant them.

**Authentication-layer permission.** A permission about how a principal proves its identity rather than which route it may call. `CallWithBearerToken` lets a principal use an API key (bearer token) in place of AWS SigV4. Because it authorizes no route, it is paired with route-mapped actions, for instance `CreateInference` when the key holder must call `POST /v1/messages`.

**Management event.** The AWS CloudTrail class for control-plane operations, as opposed to Data events, which are high-volume data-plane operations. Actions reach this class for two reasons. Workspace, external key, telemetry destination, compliance, and rate limit increase request actions are there as organization-scoped control-plane operations. Vault and webhook actions from Claude Managed Agents are there because they hold secrets, namely vault credentials and webhook signing secrets, and benefit from default-on audit logging. The other Claude Managed Agents actions are Data events.